`async_tools` on a Claude Managed Agents session (the setting that lets the agent work while tool calls are pending) should stay off in three platform or model cases: on Amazon Bedrock, on a self-hosted Claude Managed Agents server, and on a model that doesn't support async tools. The second case is easy to misread. A self-hosted Claude Managed Agents server is not the same thing as a self-hosted sandbox, and the exclusion names the server.